**Q: Putting recurring tickets on the calendar for our Claude Platform MCP tunnel. Which chores belong there?**

Schedule credential rotation and image updates. For MCP tunnels on Claude Platform (research preview), rotate two credentials on a regular schedule: the server certificate and the tunnel token. If you ever suspect a compromise, rotate them immediately instead of waiting for the next ticket.

For images, track new proxy releases so the stack stays current, and pin each image by its SHA-256 digest. The two practices go together: the digest fixes exactly which image runs, and watching releases tells you when there is a newer one to pin.